**Budgeting for always-on code scanning**

Helen, a finance partner for engineering, is asked to approve continuous vulnerability scanning across several busy repositories. She wants to know what the licence fee is and how to stop the bill from drifting.

Claude Security, a beta capability in Claude.ai for Claude Enterprise accounts, carries no additional platform fee. Scans are charged at direct token cost.

If her Enterprise plan has Standard and Premium seats, usage credits must be turned on first.

Two things drive the cost: how large the repositories are and how often they change. Helen should therefore ask engineering about both and set spend limits that match the usage they expect.

She can also cap this feature separately. Once Claude Security has been enabled, a separate spend limit can be set for it.